Three situations call for a Claude for Government tenant administrator to contact Anthropic about an organization, one of the workspaces in the tenant. The first is wanting a different name for an existing organization. The second is wanting to switch an organization to another billing account, meaning another pool of credits and seats. The third comes up in the **Add organization** section of the Organizations page, when the required account doesn't appear under **Billing account**.